Couples on a wedding planning site get a fixed allowance for the venue-hunting agent. One bride's follow-up comes back as an error, an earlier note of hers sits unanswered, and the activity feed shows no failed lookups.

All three symptoms match a Claude Managed Agents (beta) session with async tools that has stopped at its budget. On the primary thread, new calls from the agent's scripts fail at this point, and those failures have no event, which explains the quiet feed. The next message that the site sends gets a 400 error.

The unanswered note is a message that the API accepted just before the cap. It waits at least until the budget is raised or removed. To let the search go on, the site raises or removes the session's budget and then resends the message that was rejected.